**Does my skill-command hook see everything a skill tries to run, or only some of it? And does it switch off in bypass mode?**

It sees the commands that got through permissions. In Claude Code (v2.1.332 or later), the `PreSkillShellCommand` hook fires before an injected command, meaning a shell command that runs while a skill or a command such as `/security-review` loads. Claude Code performs its permission check on injected commands first and calls your script afterward, so the script receives only the commands that passed that check. A command that didn't pass never reaches it.

The hook does stay active in `bypassPermissions` mode, so a logging or blocking script still runs there. Earlier versions of Claude Code run injected commands without calling the hook at all.